Cloud platform APIs are the route for using Claude through AWS, Google Cloud, or Microsoft Azure instead of the first-party Claude API. They integrate with the cloud provider's billing and its IAM (identity and access management). Cloud platform APIs work best for existing cloud commitments, specific compliance requirements, and consolidated cloud billing. The tradeoff is that the available features, and the timing of their arrival, vary from one platform to another.